**Is signing in with Claude stable enough to lock into my production app?**

Treat it as prerelease software. Signing in with Claude is a Beta Service, which means its endpoints, parameters, and behavior can change during the beta, and it might not be suitable for production use. A request that works against the sign-in endpoints today could need changes before the beta ends, so plan for that maintenance if you build on it.

The service is provided under your agreement with Anthropic, such as the Commercial Terms of Service, together with the Service Specific Terms. Read those before deciding how much of your login flow should depend on it.